**What `mcpdo` does**

`mcpdo` holds a connection to a Model Context Protocol (MCP) server open across many calls. It suits explorations in which reconnecting for every MCP Inspector `--cli` invocation gets in the way: a multi-step flow over one session, a log that you watch, or an agent using a server's tools mid-session. Each connection runs one call at a time, so commands sent to the same connection from other shells wait their turn.